**Q: I'm defining a type for the Claude cost report response. I figured it returns a bare array of rows. Is that right?**

No, the rows are wrapped in an object. A 200 response from the Claude API's beta Get Cost By Dimension endpoint (`GET /v1/organizations/analytics/cost`) has four top-level fields. The `data` field is the array of cost rows. The `data_refreshed_at` field is the timestamp of the export the response was served from; it is null when no export yet covers any part of the range, and `data` is then empty. The boolean `has_more` says whether another page exists. Finally, `next_page` is the cursor you pass as the `page` parameter, or null when `has_more` is false. Make both `data_refreshed_at` and `next_page` nullable strings in your type.